`parent_tool_use_id` is a field on Claude Agent SDK messages that come from within a subagent's context. A subagent is a separate agent instance that the main agent spawns for a subtask. Checking the field while iterating over the messages from `query()` shows that a message originated inside a subagent's execution. In Python:

```python
if hasattr(message, "parent_tool_use_id") and message.parent_tool_use_id:
    print("  (running inside subagent)")
```